Lucía administers the workspace for a property management team. Each agent types the same long preamble whenever they ask Claude for help: what the team does, how reports should look, where the information lives. She wonders whether she has to configure things person by person.

With Claude Tag, setup belongs to the channel. The tools connected to a channel, its instructions and its routines work for everyone in it, so the effort is made once and serves the whole group. Each addition makes the next request shorter and the result better.

Lucía can put the effort into the team's public channel and encourage agents to ask there. Shared setup is one of the things a public channel offers that a DM cannot, and it is among the reasons to pick the public channel when several places would fit.